Before a long holiday closure, Ingrid, the office manager at an architecture practice, plans to switch off the machine that receives meeting notifications from Zoom. She assumes the address was approved once at setup and will simply work again on her return.

The webhook server example in the Zoom plugin (anthropics/knowledge-work-plugins) says otherwise. According to it, Zoom automatically revalidates webhook endpoints every 72 hours, and if revalidation fails 6 consecutive times, Zoom disables the webhook. The endpoint is the public URL that receives Zoom's event notifications.

The example also lists the warnings along the way: a first email notification after 2 failures, a second email notification after 4 failures, and the webhook disabled at 6 failures. Ingrid should keep the server running through the closure, or have someone watch for those two emails and restore it before the sixth consecutive failure.